A developer building a floor-plan generator wrote his own code to copy the agent's helper scripts onto his server, and now running one fails with a permission error. He uses a self-hosted Managed Agents (beta) sandbox, and those scripts belong to skills attached to the agent.

Skills are stored by Anthropic and downloaded into `{workdir}/skills/<name>/` before tool calls begin. The `ant` CLI and the SDK mark downloaded skill files executable automatically. Anyone who implements the download themselves has to set permissions on their own, which is the step his code skipped.

He can either set the executable permission in his downloader or drop it and let the SDK do the job. `AgentToolContext`, the SDK's context object for tools, handles the download when it is given both `client` and `session_id`, as in `AgentToolContext(workdir=, client=, session_id=)`.